`test/fixtures/sample-turns-expected-output.md` is a file in the GitHub repository anthropics/claude-code-action. It is a test fixture: it holds the Markdown "Claude Code Report" expected for a sample run. None of its specifics describe a real run. The path `/path/to/sample/file.py`, the repository `example-org/example-repo`, pull request 123, the per-turn token counts, the $0.0347 cost and the 18.8s duration are all made-up sample data.